Consider a developer whose AI tool needs an index of the documentation for Claude Platform, in a form suited to a large language model (LLM). Anthropic publishes an LLM-optimized documentation index that fits this need and lists it among its resources for AI ingestion. The address is https://platform.claude.com/llms.txt, and the file is called llms.txt.